**Q: New to Claude Code. What path formats can go inside `Read(...)` and `Edit(...)` permission rules?**

Both rule types use gitignore pattern syntax for Claude's file tools, and the start of the pattern decides where it is anchored. There are four types:

* `//path` is an absolute path from the filesystem root: `Read(//Users/alice/secrets/**)` matches `/Users/alice/secrets/**`.
* `~/path` starts at your home directory: `Read(~/Documents/*.pdf)` matches `/Users/alice/Documents/*.pdf`.
* `/path` is relative to the settings source that defines the rule: in project settings, `Edit(/src/**/*.ts)` matches `<primary working directory>/src/**/*.ts`.
* `path` or `./path` is relative to the current directory: `Read(*.env)` matches `<cwd>/*.env`.

The common mistake is reading one leading slash as absolute. In Claude Code rules, an absolute path takes two slashes.